An engineer named Tomasz has to tidy a large Lua project before handing it to another team. A badly named function is called from many files, the layout is inconsistent, and the documentation is thin. He wants Claude to work with knowledge of the whole codebase while helping him in Claude Code.

Lua LSP, a plugin that brings the Lua Language Server into Claude Code, fits this job. Its listing says it enables Claude to understand a Lua codebase with full language server capabilities, including reference finding, symbol renaming, code formatting and syntax validation, with over 20 supported annotations for documentation. Reference finding locates the places that use the function, and symbol renaming changes its name. Code formatting deals with the layout, syntax validation checks that the code is well formed, and the annotations apply to his documentation work.